Search measurement, technical SEO, content and AI visibility are the four areas of work that one Claude marketplace plugin says it covers with 120 SEO, AEO and GEO skills. The count of 120 and the list of areas are claims made by the plugin's own listing on claude.com. That plugin is named SEO Toolkit & AI Visibility - Automations.app.